Suppose a PDF is needed for only a day of Messages API requests to Claude. The TypeScript SDK can upload it to the Files API with an expiry in the same call, then show when that expiry falls. A day is 86400 seconds. The duration goes in through `expires_in_seconds`, and the resulting time is read from `expires_at` on the upload result.

```typescript
import Anthropic, { toFile } from "@anthropic-ai/sdk";
import fs from "fs";

const client = new Anthropic();
const oneDay = await client.files.upload({
  file: await toFile(fs.createReadStream("report.pdf"), undefined, {
    type: "application/pdf",
  }),
  expires_in_seconds: 86400,
});
console.log(oneDay.expires_at);
```